**Our tutoring app sees a rush of students, then silence for twenty minutes or more. The first student back always waits longer. Options?**

Those quiet stretches outlast the default Claude prompt cache's 5-minute TTL (time to live), so the next request has to write the cache cold. For bursty Claude API traffic with idle gaps longer than the TTL, you have two choices:

- Schedule a re-warm just under the TTL. A re-warm is a `max_tokens: 0` request that writes the cache at your `cache_control` breakpoint without generating output.
- Switch to `ttl: "1h"` and re-warm less often.

A pre-warmed entry is subject to the TTL like any other. During the rushes themselves no timer is needed, since real requests less than 5 minutes apart keep the cache warm.